**Seeing `third-party` where a plugin name should be**

The literal value `third-party` in exported Claude Code OpenTelemetry data does not always mean the plugin came from the third-party marketplace tier. A community-tier plugin gets the same placeholder, for both its own name and its marketplace's name, as long as `OTEL_LOG_TOOL_DETAILS=1` has not been set. Only official-tier names pass through as they are by default. This behavior belongs to the plugin loaded event, in its `plugin.name` and `marketplace.name` fields.